Thirty seconds is the longest a Zoom meeting bot waits between reconnection attempts when `std::min` caps the exponential delay at `30000` ms. To avoid a thundering herd of simultaneous retries, a random amount can be added to the exponential delay instead:

```cpp
int jitter = rand() % 1000;  // Random 0-1000ms
int delay_ms = base_delay + jitter;
```

For growth by a fixed step, `config.reconnect_base_delay_ms * reconnectionAttempt` gives the delay. The Zoom plugin's Meeting SDK Bot (Linux) guide in anthropics/knowledge-work-plugins calls these capped exponential, jittered and linear backoff.